**Reading Outlook mail and OneDrive files from a Claude chat**

Amira coordinates construction projects and does most of her thinking in Claude chats. She wants Claude to read her Outlook mail from a supplier and the schedule stored in OneDrive, so she can stop forwarding text to herself and pasting it in. She has seen two similarly named options and is unsure which applies.

For her goal, the Microsoft 365 connector is correct. A connector gives Claude access to a person's tools and data, and this one makes Microsoft 365 data such as Outlook mail and OneDrive files available in chat. It does not place Claude in the Office apps. Had Amira wanted Claude inside Word, Excel, PowerPoint, or Outlook to draft documents and email there, she would need Claude for M365 instead. The deciding question is where she wants to work with Claude.